Luis wants an outside contractor to follow a live progress board that he built in Claude Code, so he sends a public link. The contractor sees the page, but the live panels are missing.

The board is an artifact, a page published to claude.ai, that fetches data through MCP connectors. Luis can share a connector-backed artifact within his organization or publicly, as his plan and organization settings allow. Connector calls, however, don't run for a viewer who opens the public link without signing in to claude.ai, or for one from outside his organization. That viewer sees the page without its live sections. The contractor is outside the organization, which explains the gaps.

Connector calls from artifacts are available on Pro, Max, Ultra, Team, and Enterprise plans, with Claude Code v2.1.209 or later.